A platform engineer inherits an old admin script that lists the company's tunnels in the Claude API, reveals their tokens and occasionally rotates them. Before extending it, he wants to know whether these calls are still the current way to work.

In Anthropic's beta Organization API reference, every one of these tunnel endpoints carries the label Deprecated:

```
GET  /v1/organizations/tunnels
GET  /v1/organizations/tunnels/{tunnel_id}
POST /v1/organizations/tunnels/{tunnel_id}/archive
POST /v1/organizations/tunnels/{tunnel_id}/reveal_token
POST /v1/organizations/tunnels/{tunnel_id}/rotate_token
```

The first two are List Tunnels and Get Tunnel. The three `POST` actions are Archive Tunnel, Reveal Tunnel Token and Rotate Tunnel Token, each addressed to a single tunnel by its `tunnel_id`. None of the five escapes the deprecation, so the engineer should treat the whole script as resting on deprecated endpoints rather than adding new features on top of it.